**Is there any way in Desktop Commander to look at its settings, or see how it's been used? I'm new to it and can't tell what those tools would be called.**

Four tools cover that ground in Desktop Commander, the Claude marketplace extension that gives Claude access to local files and the terminal:

```
get_config
set_config_value
get_usage_stats
get_recent_tool_calls
```

For settings, the names to know are `get_config` and `set_config_value`, which by their names retrieve the configuration and set a configuration value. For usage, the tools are `get_usage_stats` and `get_recent_tool_calls`, whose names point to usage statistics and to recent tool calls. They appear in the same Desktop Commander tool list as the extension's file, search and process tools.